**Where Anthropic handles customer data for commercial products**

Anthropic's commercial products include Claude Enterprise and the Anthropic API. The question of where their servers are located has several answers, because routing, storage and internal processing are described separately. This passage applies to the commercial products only. Claude Free, Pro and Max are consumer products, and a separate Anthropic Privacy Center article covers them, including when an account on one of those plans uses Claude Code.

*Providers.* Customer data is not processed by a single cloud vendor. Anthropic relies on multiple cloud service providers for this work and documents them in its Subprocessor list.

*Traffic routing.* Routing concerns where customer traffic is sent. Under the default arrangement, Anthropic may route it to select countries in the US, Europe, Asia and Australia. The default applies unless something else has been agreed upon or the customer has given instructions.

*Storage.* The storage location is narrower than the routing locations. Data is stored in the US, and this holds even though traffic may be routed to select countries in Europe, Asia or Australia.

*Internal processes.* Anthropic may also process data for its own internal processes, such as safety-related review, product support or incident response. That processing may take place in countries where Anthropic or its affiliates operate.

A customer who asks whether Claude Enterprise or the Anthropic API runs on EU servers therefore gets a layered reply. Select European countries are among the possible default routing destinations, the data is stored in the US, and internal processing may occur wherever Anthropic or its affiliates operate.